**Q: My hunch is that places where AI use is lower stick mostly to coding, and heavier adopters spread it around more. Does that hold up?**

It does, according to Anthropic's 2025 Economic Index. Lower-adoption countries concentrated over 50% of their usage on coding alone, while high-adoption regions showed diverse AI applications across education, science and business operations. The 2026 State of AI Agents Report sums this up as "Geographic maturity predicts usage diversity." It extends the point to companies as well, saying that as organizations mature in AI adoption they tend to diversify beyond their initial use cases. The report describes that broadening as something worth planning for.